**Q: If I only pick M&A when setting up the corporate-legal plugin, I can still add board work later, correct?**

Correct. In the cold-start interview of the corporate-legal plugin (anthropics/claude-for-legal), the practice-area modules you select determine which sections are built in your practice profile and which skills become active. Interviews for unselected modules are skipped entirely, so choosing only M&A skips the board, public company and entity management interviews. To add a module afterward, run:

```
/corporate-legal:cold-start-interview --module [name]
```

You can also pick several at the start. The skill notes that more than one module is common and that all four is not unusual for a GC.